**Q: We host GitLab ourselves and use it for plugin marketplaces. How would I tell from the Compliance API when that setup was added or removed?**

A: Use two activity types on `GET /v1/compliance/activities`. `gitlab_configuration_created` is recorded when an organization admin creates a self-managed GitLab configuration for syncing plugin marketplaces. `gitlab_configuration_deleted` is recorded when an organization admin deletes a self-managed GitLab configuration. Edits in between fall under a third type, `gitlab_configuration_updated`. All three describe actions by an organization admin. For example, this request shows when a configuration was removed:

```
GET /v1/compliance/activities?activity_types[]=gitlab_configuration_deleted
```